Organizations that already hold an Anthropic commitment can apply it to a data and AI platform sold through the Claude Marketplace. That platform is Snowflake, whose products Snowflake CoCo, Snowflake CoWork and Cortex Agents are powered by Claude. Applying a commitment is an option only where one exists, and the Claude Marketplace is the channel in which the Snowflake listing offers it.